**`--app-info` in the MCP Inspector CLI**

`--app-info` probes the security posture of an MCP App (an MCP tool that carries a UI widget), and the tool is never called in the process.

```bash
mcp-inspector --cli --transport http --server-url https://example.com/mcp \
  --method tools/call --tool-name <tool> --app-info --advertise-apps
```

The MCP Inspector CLI prints a single JSON line on stdout. Its exit code is `0` when the tool has an app and `2` when it does not, so a shell chain joined with `&&` short-circuits on a tool without an app.